The owner of a small accounting practice reads that large corporations are confident about AI agents and asks why that should matter to a firm of her size.

The 2026 State of AI Agents Report offers two arguments. The first is that enterprise optimism is a significant signal because larger organizations typically move more cautiously, with longer evaluation cycles, stricter governance requirements and higher bars for proof of value. When enterprises express strong confidence, the report says, it suggests they are seeing results at scale and not just in pilots. The second argument concerns her more directly: according to the report, enterprise adoption drives vendor investment in security, compliance and integration capabilities, and those eventually benefit organizations of all sizes. Both points are the report's interpretation of its survey results.